Suppose a teammate posts at the top level of a Slack channel and asks `@Claude` to pull together the open launch items. The message is first picked up by the session that belongs to the channel. Because the request calls for investigation and tools, the work continues in a thread beneath the message, and that thread stays tied to a session of its own afterward. A task needing a longer exchange is handled the same way. Claude Tag calls what runs in the thread a working session.